A dental-supply distributor's back-office bot attaches all fourteen of its instruction folders to every Claude API call, just in case one is needed. Most calls only draft a Word report.

Those folders are Agent Skills, listed in the `container` of a Messages API request, and including Skills that a task does not use affects performance. Several Skills belong together when a job spans more than one document type or domain. Three combinations fit well: data analysis in Excel with presentation creation in PowerPoint, report generation in Word with export to PDF, and custom domain logic with document generation.

For the distributor, each workflow gets its own short list. The monthly sales review might carry the `xlsx` and `pptx` Skills, while the other twelve stay out. Within a workflow, a stable list also helps prompt caching.